Claude Fable 5.2, Claude Fable 5.1, Claude Opus 5.5, Claude Sonnet 5.5 and Claude Haiku 5.5 share a knowledge cutoff of June 2026, meaning that each was trained on data up until that month. It is the most recent cutoff among the models whose training dates Anthropic lists in the Claude Help Center. All five may still be unaware of events or information from after June 2026.